**A mod's pane shows the default after `/clear`**

If a Claude Code mod's counter drops to `0` after the user runs `/clear`, `/resume`, or `/branch`, a likely cause is that it loads its saved value from `$.store` into `$.state` only at `session.start`. Those three commands reset `$.state` to its defaults. The damage can go beyond the display, since a callback that then saves the `$.state` value replaces the stored one. The same commands fire an event the mod can use to copy the value again: `classic.SessionStart`.